The exclusions paragraph of the Binder Gauntlet template statement, found in Anthropic's anthropics/life-sciences repository, opens with "We will not". An organisation adopting it commits not to design binders, inhibitors or mimics for toxins, for proteins of human, animal or plant pathogens, or for any agent or activity that its institution handles under enhanced containment. It further commits not to ask for modifications intended to increase the toxicity, transmissibility or host range of anything.